Reading the user's files, starting processes, and reaching the network are all open to code that runs with the user's own access, and that is how every allowed Claude Code mod runs. Administrators who rely on existing controls, including deny and ask rules, managed hooks, WebFetch policy, marketplace restrictions, the directory trust prompt, and `claude --safe-mode`, get no isolation layer from them. Those controls decide things such as whether a mod (a plugin whose code executes inside Claude Code) loads or whether a tool call proceeds. They don't sandbox it.